**Preprint access in Claude: the bioRxiv connector**

A preprint is an unpublished manuscript that scientists share before a journal has formally published it. In the biological and health sciences, the leading preprint servers are bioRxiv and medRxiv, both operated by openRxiv. bioRxiv carries basic research across more than 25 life science disciplines and hosts over 310,000 preprints. medRxiv specializes in clinical and health research.

The bioRxiv connector gives Claude access to both servers, so a researcher can search, retrieve and summarize preprints and follow new work months before peer-reviewed publication. The integration relies on Claude's ability to use remote connectors. On the provider side, it queries the official bioRxiv/medRxiv RESTful API, which serves metadata held in their PostgreSQL database.

Nine primary tool calls make up the connector:

- search_preprints
- get_preprint
- get_categories
- search_published_articles
- search_biorxiv_publications
- search_publisher_articles
- search_by_funder
- get_content_statistics
- get_usage_statistics

Early access comes with a limit on what the material proves. Preprints on these servers pass basic screening for plagiarism and non-scientific content, but they are NOT peer-reviewed. Each one receives a DOI, the identifier that makes it citable, and version control tracks its revisions over time.

The intended users include academic researchers, grant reviewers and funding officers, journal editors and publishers, pharmaceutical and biotech scientists, science journalists, meta-researchers and bibliometricians, and PhD students and postdocs. For researchers in fast-moving areas, preprints provide a lead time of 3-12 months over formal publication.